`Remote session not found.` and `Local session not found.` are both 404 messages in the Claude Compliance API, but time affects them differently. The first concerns sessions that run in the cloud, and it clears when its cause is a `pending` session that then starts. The second concerns sessions that run on users' machines. Those sessions have no provisioning (`pending`) state, so that message has no transient form and there is no session start to wait for.